**Q: If I change `tool_choice` mid-conversation, do my cached tool definitions get thrown out? Same question for attaching an image.**

They stay cached in both cases. Despite its name, the `tool_choice` parameter affects only message blocks in Claude prompt caching. Changing it invalidates the messages cache, and the tools and system caches remain valid.

Images behave the same way: adding or removing one anywhere in the prompt invalidates the messages cache and leaves the tools and system levels untouched. The cache is layered `tools` → `system` → `messages`, so these changes hit only the last layer. Editing the tool definitions themselves is different, because modifying names, descriptions or parameters invalidates the entire cache.